To keep prior results intact, every invocation writes to a fresh minute-stamped folder, `$CLAUDE_HEALTHCARE_DATA/fraud-detection/out/run-$(date +%Y%m%d-%H%M)`. One catch is that the variable naming it is lost between separate Bash calls, so later shell blocks must set it again to the identical absolute path:

```bash
export FRAUD_OUT_DIR="<abs path from step 3>"
```

That variable, `FRAUD_OUT_DIR`, is respected by all scripts in Anthropic's `fraud-detection` skill from the anthropics/healthcare repository, where step 3 creates the folder.